**Q: Can legal-builder-hub suggest community skills based on what I'm working on? And can I switch that off if it gets noisy?**

Yes on both counts. The legal-builder-hub plugin in Anthropic's anthropics/claude-for-legal repository includes this command:

```
/legal-builder-hub:related-skills-surfacer
```

It recommends skills worth trying based on recent activity in your other plugins, and it nudges you when you are doing something the community has a skill for. The nudges are optional. At the end of setup, the plugin's cold-start-interview skill has Claude ask: "The related-skills-surfacer will nudge you when you're doing something the community has a skill for. Want that on or off?" Any answer given in that interview can be changed later.